A developer at a marketing agency deletes a finished campaign's agent conversation, then sees the agent's notes about that campaign still available and its working files still on the Kubernetes cluster. She wonders whether the delete failed.

It worked, but its reach is limited. In self-hosted Claude Managed Agents, where you run the server, database, and sandboxes, deleting a session through the API removes the session and its history from your database, apart from the session's ID. It doesn't reach copies elsewhere, such as:

* Database backups
* Exported logs and traces
* What the agent wrote to a memory store

On Kubernetes, the session's `/workspace` volume can also stay after the delete. If she wants the campaign fully cleared out, she has to handle each of those places separately, including freeing that volume.